**`error.details.error_code` in usage analytics errors**

`error.details.error_code` is the field of the response body that holds the specific error code when Get Token Usage By Dimension fails with an endpoint-specific error. Get Token Usage By Dimension is the beta Claude API endpoint `GET /v1/organizations/analytics/usage`, which reports token usage across a date range. Its listed code, `cmek_key_disabled`, is the value of this field in a response with HTTP status 400.